Four earlier work products feed the finished Word report in the initiating-coverage skill's equity research workflow: a 6-8K-word company research document, a six-tab Excel financial model, a valuation analysis carrying a price target and recommendation, and a zip of 25-35 PNG or JPG charts with an index inside. They come from Tasks 1, 2, 3 and 4 respectively. The step that turns them into the final DOCX initiation report is Task 5, called Report Assembly, in this skill from the anthropics/financial-services repository.